Hana leads a small game studio and has a script that stops certain shell commands in Claude Code. She wants to know what Claude actually learns when a command is refused, so she can word the refusal usefully.

When a `PreToolUse` hook on Bash blocks a command by exiting 2, Claude Code hands the script's stderr to Claude as the tool's error. Suppose her `no-rm.sh` does this:

```bash
echo "Blocked: rm commands are not allowed" >&2
exit 2
```

Claude then receives:

```text
PreToolUse:Bash hook error: [${CLAUDE_PROJECT_DIR}/.claude/hooks/no-rm.sh]: Blocked: rm commands are not allowed
```

The line names the event and tool, shows the hook in brackets, and ends with her stderr text. Hana should therefore write the explanation to stderr with `>&2`. If the hook also prints JSON with a blocking decision, its reason is used instead.